# `client.beta.dreams` (Anthropic Python SDK)

`client.beta.dreams` is the beta resource in the Anthropic Python SDK for the /v1/dreams endpoints. Four of its methods return a `BetaDream`: `create(**params)` (POST /v1/dreams), `retrieve(dream_id)` (GET /v1/dreams/{dream_id}), `archive(dream_id)` (POST /v1/dreams/{dream_id}/archive) and `cancel(dream_id)` (POST /v1/dreams/{dream_id}/cancel). The fifth, `list(**params)`, calls GET /v1/dreams and returns a `SyncPageCursor[BetaDream]`. In the example, `client` is the SDK client and `params` holds request parameters.

```python
client.beta.dreams.create(**params)
client.beta.dreams.retrieve(dream_id)
client.beta.dreams.list(**params)
client.beta.dreams.archive(dream_id)
client.beta.dreams.cancel(dream_id)
```